A trivia app's question writer runs on the Claude API, and its developer is scripting the cost search as a small state machine. She wants to know which cases depart from "pass goes down a model tier, fail goes up an effort level."

The model × effort walk has exactly one branch and one upward move. The branch is the overlap probe. After tier k fails and then passes at higher effort, cells of tier k-1 that project under c*, the cost of the incumbent passing cell, may still be run. This overlap sets the smaller model working hard against the smarter model barely trying. The upward move is the extension trigger: if the top row's low-effort cell fails and that row's passing cells price near the tier held above the grid, that tier's low-effort cell gets probed before the walk stops.